The icd10-cm-skill in Anthropic's Claude for Healthcare plugin has a rule for add-on codes, which are ICD-10-CM codes assigned in addition to a base code. An add-on accompanies its base code and never replaces it. The skill's example is resistant hypertension, I1A.0, which is assigned in addition to I10. Whenever an add-on is used, the base code stays on the claim.